A marketing operations specialist learns that a campaign skipped some customers because their email field was blank. He wants a check for missing values, and he wants it to run on a timetable so that nobody has to remember it.

With the Atlan plugin for Claude Code he can set up a data quality rule, a check applied to data in an asset. The plugin's capabilities include creating these rules, scheduling them and managing them, which matches his need for a check that repeats and can be maintained later. After installing the plugin and logging in by running `/mcp`, he writes a natural language prompt such as "Create a data quality rule to check for null values in the email column". Scheduling and management are available through the same plugin.